Every time Hana rewrites the instructions for her recipe-summary app, she pastes in three favorite examples, reads Claude's replies and decides by gut feeling whether things improved. She suspects that she is fooling herself and wants a repeatable way to score each version.

The "Prompt evaluation" module of the Claude Academy course "Claude with Google Cloud's Vertex AI" covers this subject. An eval, short for evaluation, is the module's term for such a test. After an introductory lesson, the module presents a typical eval workflow, then generating test datasets and running the eval. Two lessons on grading follow: "Model based grading" and "Code based grading". Hana can study the test dataset lesson to move past her three examples and the grading lessons to replace her gut feeling. The module is the course's second and ends with the "Quiz on prompt evaluation".